**My run died during the verification wave. On a rerun, are finished verdicts reused, or only the first-wave results?**

Both are reused whenever the prompt is identical. In Anthropic's Python orchestration mode example for the Claude API, subtask agents and verifier agents share one function:

```python
def run_one(prompt: str) -> str:
    try:
        return journaled(prompt, lambda: run_subagent(model, prompt))
    except Exception as error:
        return f"(subagent failed: {type(error).__name__}: {error})"
```

`journaled` looks up the SHA-256 of the prompt in a local JSON file and returns the recorded result if there is one. Otherwise it runs the subagent and saves the output. Sharing `run_one` also gives both kinds of agent the same failure handling: an exception becomes the string `(subagent failed: <type>: <error>)` in place of that one result, and the run carries on.